An embedded engineer named Ingrid already has a board she likes and firmware she wrote herself. She wants it to talk to the Claude desktop app, and she has no interest in adopting somebody else's pet animations just to get a connection.

She doesn't have to. Makers building their own BLE (Bluetooth Low Energy) device for the Claude desktop apps need none of the code in Anthropic's anthropics/claude-desktop-buddy repository, whose ESP32 desk pet is an example. What Ingrid needs is the repository's `REFERENCE.md`, which documents the wire protocol: the Nordic UART Service UUIDs, the JSON schemas, and the folder push transport.

She can write her firmware against that document. To connect it, the Claude app for macOS or Windows must be in developer mode, since the BLE API is available only there and isn't an officially supported product feature.